**What is Higgsfield AI, and who is it meant for?**

Higgsfield AI is an AI creative production platform built for marketing teams, agencies, and filmmakers. It has a listing on the Claude Marketplace, where it carries the label "Powered by Claude." The listing sums up the product in one line: "Turn creative briefs into videos, images, and ads for creators and marketing teams." In practice, the starting point is a creative brief, and the output is visual content in the form of video, still images, or advertising.